**Q: How much CPU and RAM does each sandbox get in the OpenShell quickstart for Claude Managed Agents, and how do I cap it?**

The quickstart sets no limits by default. To add some, put flags in the `SANDBOX_CREATE_ARGS` variable when you launch `start.sh`, the script that builds the image and starts polling for sessions. The flags are passed to `openshell sandbox create`:

```sh
SANDBOX_CREATE_ARGS="--cpu 2 --memory 4Gi" ./start.sh
```

One condition matters. Rootless Docker without cgroup delegation accepts both `--cpu` and `--memory` and enforces neither, so on such a host the flags being accepted does not mean the NVIDIA OpenShell sandbox is actually limited.